The discover-brand skill, part of the Brand Voice plugin for Claude Cowork, handles the case where only one platform in total is connected by telling Claude to warn the user but proceed. The warning names the connected platform and reads in part: "Discovery works best with 2+ platforms for cross-source validation. Results from a single platform will have lower confidence scores."